**Where the `thinking` field is stable**

Whether Claude is reached through Amazon Bedrock, Amazon Bedrock (bedrock-runtime), Claude Platform on AWS, Microsoft Foundry or the Claude API itself, one feature carries the same stable status, and it keeps that status on Claude Models on Google Cloud in both the Google managed and Anthropic managed forms. That feature is thinking, configured with the Messages API `thinking` field. On data retention, thinking is eligible for ZDR (zero data retention), with the caveat that Covered Models are subject to restrictions.